Mei ran her invoice-matching agent's test set once, saw a good score and nearly shipped the cheaper setup. The next morning the same settings missed different invoices. With agents on the Claude API, both the pass rate and the specific items that fail vary between runs of an identical configuration, so each model and effort combination needs multiple trials.

The Claude Cookbook cost optimization guide (August 9, 2026) shows the spread on a ten-claim eval: Haiku scored 7/10 and then 4/10, and Sonnet at low effort missed CLM-010 in one trial but CLM-008 and CLM-009 in the other. Its Python loop repeats each configuration, using the notebook's own `run_eval` and `adjudicate` helpers:

```python
for trial in (1, 2):
    run_eval(
        partial(adjudicate, model=model, effort=effort, cache=True),
        label,
        quiet=True,
        trial=trial,
    )
```

Mei compares misses across trials before choosing a configuration.